**Finding which subagent spawned a nested subagent**

With Claude Code v2.1.202 or later, a past transcript read through the TypeScript Agent SDK can show which subagent spawned a nested one. The spawning subagent's `agentId` is stored in `parent_agent_id` on the nested subagent's `SessionMessage` entries from `getSessionMessages()`. Three kinds of message have `null` in that property: those from the main session, those from top-level subagents, and those from older sessions.

```typescript
import { getSessionMessages } from "@anthropic-ai/claude-agent-sdk";

async function nested(sessionId: string) {
  const messages = await getSessionMessages(sessionId);
  return messages.filter((msg) => msg.parent_agent_id !== null);
}
```